**Q: What happens when the URL I give Claude's web fetch tool points to a PDF instead of a webpage? Do I need to download it and attach it separately?**

No separate attachment is needed, because the web fetch tool handles PDF documents as well as webpages. In general, the Claude API retrieves the full text content from the specified URL. For a PDF, the API returns the content as base64-encoded data and processes it like a PDF document that you had attached directly. Claude then analyzes the fetched content and answers, with optional citations. If you inspect the fetch results, expect base64 data for PDFs.